**When to skip compaction**

Compaction on the Claude API (edit type `compact_20260112`, used with betas enabled) distills the contents of the context window into a summary so that an agent can continue a long conversation. The process is lossy, because specific details get summarized away. For that reason, compaction is best left off when sessions are short enough to stay under the context limit naturally. In that situation the extra headroom goes unused, and the agent pays in fidelity while getting nothing in return.